An IT automation engineer named Marco is drafting an onboarding script in Rust for a company that just acquired a smaller firm. His plan has a step that registers the new team's Slack workspace and another that removes a retired one, but he can't find calls for either.

In the Anthropic Rust SDK, Claude Tag Slack workspaces are a beta organization resource reached through `client.beta().organization().claude_tag().slack_workspaces()`. That accessor has exactly three methods: `retrieve` reads one workspace, `update` modifies one, and `list` returns a page of them. It has no `create` method and no `delete` method, so neither of Marco's two steps can be written against it.

His script can still use `list` to check which workspaces the organization has, and `update` to change one that already exists.